The Authorization Interest Group for the Model Context Protocol (MCP) keeps its activity in two places: one channel, `#auth-ig` on the MCP Contributors Discord, and one recurring call. Discussion happens there, and rough consensus is reached there. What the group produces is drafts and demos rather than new standing groups, while its charter sets the scope of what gets discussed.